A technical writer has been asked why the company should invest in recording how staff work with AI agents, and she needs a clear statement of the payoff. Block's aim, as Head of AI Capabilities Bradley Axen put it in an Anthropic interview published October 8, 2026, is to document everything the company is learning from people doing the work and to put it into a system where everyone benefits. The intended result is that "every time you run an agent, you know it has the best context available to contribute to your work." Axen presented this as a goal. It follows from his view that, with thousands of people at Block working with AI, knowledge should be remembered by the system and not only by individuals.